**The effort parameter on Claude Haiku 5.5**

The `effort` parameter steers how deeply Claude Haiku 5.5 thinks. The model uses adaptive thinking, meaning that it decides for itself how much thinking a request calls for, and `effort` influences that decision. On the Claude API the default value is `medium`. This arrangement differs from extended thinking, the manual mode found on earlier Claude models, in which a developer sets `budget_tokens`. On Claude Haiku 5.5, `effort` is the control for thinking depth.